A security training platform generates lesson text with `claude-opus-5-6`. When a request is declined, the developer's loop resends it unchanged three more times, and it rarely helps.

A decline of this kind on the Claude API is a refusal, marked by `stop_reason` set to `refusal`, and the same model usually declines the same request again. The remedy is fallback, which sends the same request to another model. Each model has its own safeguards, so a different one can usually answer.

The developer should replace the loop with one of three routes: server-side fallback (beta), where the API retries inside one request; client-side fallback (beta), a setting on the SDK client; or a hand-written retry on another model. One consequence matters for lesson quality. The answer comes from the fallback model, which might be less capable than the first choice.